When a Claude Managed Agents (beta) session asks your Python client to run a custom tool, the arguments come in `event.input` and the call's identifier is `event.id`. Unpack the arguments into your function, then return the output with `client.beta.sessions.events.send`. The identifier goes into `custom_tool_use_id`, which ties the reply, a `user.custom_tool_result` event, to the originating `agent.custom_tool_use` event.

```python
def get_weather(city: str) -> str:
    return f"{city}: 18°C, clear"

for event in stream:
    if event.type == "agent.custom_tool_use":
        result = get_weather(**event.input)
        client.beta.sessions.events.send(
            session.id,
            events=[{
                "type": "user.custom_tool_result",
                "custom_tool_use_id": event.id,
                "content": [{"type": "text", "text": result}],
            }],
        )
```